**Q: I'm new to the Claude for Manufacturing plugin. When `quote-build` estimates machining through CAD, which CAM operations does it need from the CAD tool?**

The plugin's CAD adapter reference (`cad-adapter.md`, in the `design-space-explore` skill) defines five operations for the `quote-build` CAM path:

1. **Create setup** covers machine class, stock and work coordinate system. There is one setup per `setups` row of the geometry estimate, and stock-to-leave is set explicitly.
2. **Create operation** covers strategy, tool, geometry selection and feeds, created in `op_seq` order.
3. **`generateToolpath`** starts toolpath generation.
4. **Read toolpath** returns points along the path for the geometry check.
5. **`getMachiningTime`** gives cycle time per operation.

Every backend implementation has to expose these five. Fusion is the CAD backend the plugin reaches today.